To stop this Deny statement from catching Anthropic, one condition line was placed next to `aws:PrincipalOrgID` under `StringNotEqualsIfExists`:

```json
{
  "Sid": "EnforceOrgIdentities",
  "Effect": "Deny",
  "Principal": "*",
  "Action": ["sts:*", "s3:*", "kms:*"],
  "Resource": "*",
  "Condition": {
    "StringNotEqualsIfExists": {
      "aws:PrincipalOrgID": "o-exampleorgid",
      "aws:PrincipalAccount": "804820989669"
    },
    "BoolIfExists": { "aws:PrincipalIsAWSService": "false" }
  }
}
```

Any principal in account `804820989669` is now exempt from every action and resource this resource control policy statement covers. The added key, `aws:PrincipalAccount`, is the exception used for customer-owned storage in the Enterprise Frontier Safeguards beta. A statement that has that key already takes the account as another list entry, not as a duplicate line.